**Which classifier auto mode uses with telemetry off in Claude Code**

With telemetry off and a direct connection to the Anthropic API, Claude Code's auto mode (a permission mode) switched to the server-side classifier as its default in version 2.1.282, dated September 24, 2026. A user in that situation who does not want the server-side classifier can opt out with a single variable, `CLAUDE_CODE_AUTO_MODE_SERVER=0`.